`/law-student:exam-forecast` is a skill in the law-student plugin of Anthropic's claude-for-legal GitHub repository. It analyzes past exams written by the same professor and surfaces patterns in them: subject weighting, recurring issue-spot traps, favored types of hypo (hypothetical fact pattern), and the mix of policy and doctrine. From those patterns it forecasts likely emphases for the student's upcoming exam. The student invokes it with a class name, along with the past exams themselves or paths to them. Its argument hint reads:

```
argument-hint: "[class name, with past exams shared or paths to them]"
```